**I only need the first few lines of a streamed Claude reply to route a ticket. Can I just abandon the stream object and send the next turn on the same SDK thread helper?**

Close it first. A turn that you stream through the message thread helper occupies the thread, and the thread is free for the next turn once you have read the stream to its end or closed it. Dropping your reference to the stream does neither.

So for ticket routing, read the lines you need, close the stream, and then send the follow-up. If you want the whole reply anyway, consuming it completely has the same effect. Message threads are a beta feature of the Messages API, and this rule holds for the helper in Python, TypeScript, C#, Go, Java, PHP and Ruby.